Priya maintains the backend of a bike-rental app. She added automated security reviews to her pull requests, saw one go red, and then watched a teammate merge it anyway. She wants a failed review to stop the merge.

With the Claude Security plugin for Claude Code running in GitHub Actions, a failed job blocks the merge only if it is a required status check. A red job alone does not block anything. In the plugin's sample pull request workflow, `.github/workflows/claude-security.yml`, the job to require is the first one, `claude-security`. The second job, `claude-security-fixes`, drafts suggested fixes after the first has ended.

Priya makes `claude-security` a required status check. That job fails unless the verdict is `pass`, or the run passes without a verdict (`skipped`). The `fail_on` input sets which findings fail the job, and its default, `high`, covers any CRITICAL or HIGH finding.